Room 14 at a music school has been renamed, and the old label is scattered through dozens of timetable text files. The developer's current method is to paste each file into a chat window, copy the corrected version out, and save it by hand.

Claude Managed Agents (in beta) removes the copying, because file operations are among its built-in tools. In the sandbox where a session runs, Claude can read, write, edit, glob, and grep files. For this job, glob finds the timetable files by name pattern, grep searches their contents for the old label, read opens each match, edit changes it, and write creates a new file listing what was altered.

The tools act on files in the sandbox, which is either an Anthropic-managed cloud sandbox or a self-hosted one. The developer builds no tool execution layer.